A build maintainer's Windows repository is full of junctions, and some older scripts spell folders in short form or in capitals. She has denied writes to one directory and wonders whether an allow rule that reaches a subfolder by another spelling would slip past the deny.

Anthropic Sandbox Runtime (srt), whose Windows support is alpha, ranks overlapping rules by whether one path lies beneath another. For example, an `allowWrite` at or beneath a `denyWrite` path grants `READ|EXECUTE` only. "Beneath" is decided on the paths as they resolve on disk, so links, junctions, 8.3 short names and letter case make no difference to the outcome.

Network shares are the exception she should note. A UNC path, the kind that begins `\\server\share`, is compared as spelled, whatever its case.